**A fully minimal Claude Code session**

Running Claude Code with no MCP tools, no attachments, no hooks and no CLAUDE.md file loading became a single mode's behavior in release 2.1.50 on February 20, 2026. Editing files directly was possible in that mode, because release 2.1.49 had given it the file edit tool on February 19, 2026, in addition to the Bash tool that it already had. This is simple mode, identified as `CLAUDE_CODE_SIMPLE`.